`UnsupportedProtocolVersionError` is the error with which a Model Context Protocol (MCP) server rejects a request when it does not support the requested protocol version. The error lists the versions that the server does support, and the client retries with one that both sides share. In protocol version `2026-07-28`, the requested version comes from `io.modelcontextprotocol/protocolVersion` in the request's `_meta`, which declares what the client is speaking on that request. The versions that a server accepts also appear as `supportedVersions` in its `server/discover` response.